**Worked example: four findings in one anthropic-sdk-go pull request**

Consider a hypothetical pull request to the Anthropic SDK for Go (anthropics/anthropic-sdk-go), reviewed under the repository's `REVIEW.md`. Each of the four findings is reported as Important.

**Casing.** The author hand-writes a new public PascalCase option in which only the first letter of "API" is a capital. In PascalCase and camelCase an initialism must be in capitals, as in `APIKey` and `UserID`, unless it starts a camelCase name. A product name that isn't an initialism keeps its own capitals, as in `GitLab`. The reviewer first confirms that the name doesn't override or implement an existing one and isn't the same option on another client, because either case exempts it.

**Optional fields and unions.** A hand-written `ToParam` sets an optional scalar field of type `param.Opt[T]` directly. The rules call for this helper, with `X` standing for the field:

```go
paramutil.ToOpt(r.X, r.JSON.X)
```

It keeps absent and `null` apart from zero. Had the code used a type switch on `AsAny()` only to read a field that the union itself already carries, that would have been reported too.

**Type assertion.** The code asserts the type of `http.DefaultTransport` with the single-value form `x.(T)`. Callers can replace that value, so the SDK doesn't control its concrete type. The reviewer asks for the `, ok` form:

```go
v, ok := x.(T)
```

**Comment.** A five-line comment sits on a symbol that is not public. The limit there is three lines. A shorter comment would still be reported if it merely restated the code.